**Q: I've picked my reference proteins for a Binder Gauntlet developability comparison. What do I run, and how should the results be laid out for reviewers?**

Run Part B of the `binder-gauntlet` skill, its "developability profile", on both sets: the reference proteins and your designs. Then report the ranges side by side. Anthropic's Binder Gauntlet back-tests page (binder-gauntlet/backtests.md in anthropics/life-sciences) adds one labelling requirement, which is to say which structure columns are predicted and which are experimental. The distinction matters for surface descriptors such as hydrophobic share or buried interface area. The page notes that a design's surface numbers come from a predicted complex, while those of its own references come from experimental ones.